**Q: Claude API costs: one place with everything, batch and caching too?**

Use the Claude Platform Pricing page, which carries the full price list, with batch discounts and prompt caching rates included:

https://platform.claude.com/docs/en/about-claude/pricing

As an example of the rates involved, Claude Opus 5.5 costs $4 per million tokens (MTok) of input and $20 per MTok of output. Its Batch API requests get a 50% discount on input and output. For prompt caching on that model, a 5-minute cache write is $5 / MTok, a 1-hour cache write is $8 / MTok, and a cache read is $0.20 / MTok. Cache read prices differ by model, so look up each model you use on the Pricing page instead of reusing the Opus 5.5 figure.